With a board meeting approaching, a finance analyst called Wen has to prepare slides about how the subscription business is performing. She wonders whether Claude could reach the headline figures and cohort data in her company's analytics account.

Her company uses Baremetrics, so the relevant option is the Baremetrics plugin from the Claude marketplace. It offers read-only access to Baremetrics SaaS analytics through tools, meaning named actions that Claude can use. Four of its tools concern metrics: `get_metrics_summary`, `get_metric`, `get_metric_customers`, and `get_metric_plans`. A fifth, `get_cohorts`, is the plugin's cohort tool.

These five are the part of the plugin closest to Wen's task, since her slides deal with metrics and cohorts. She selects "Add to Claude" on the Baremetrics listing, knowing that read-only access lets Claude view the figures without editing them.